An accounting firm hires Samir every tax season. To keep the member list tidy, the administrator removes him from the firm's Claude Team organization in May and plans to add him again in January, expecting him to pick up where he stopped.

Only part of his work returns. When a member of a Claude Team or Enterprise organization is removed and later added back to the same organization with the same email address, previous chats are restored. Previous projects are not restored, and neither are the chats associated with those projects. That includes private projects the member created.

Samir would therefore see his earlier standalone chats in January, but not the private project where he organized his checklists or the conversations inside it.